**Grace period before Claude Desktop restarts for a served configuration change**

On third-party (3P) deployments, a served configuration change that required a restart left users 1 hour on the old configuration by default. Once that time ran out, Claude displayed a restart dialog and, after 2 minutes of inactivity, restarted by itself. Administrators could choose any window from 0 to 336 hours with a key introduced in Claude Desktop v1.40609.0 on 2026-08-27 and available only in served configuration: `relaunchEnforcementHours`.